**Channel server connected, tools working, no messages arriving**

A Claude Code channel can look healthy and still deliver nothing: its MCP server connects, its tools respond, yet pushed messages never reach the session. Check the startup output for a warning that asks you to get an admin to enable a setting. This pattern appears in claude.ai Team and Enterprise organizations, and in Console organizations that deploy managed settings, when the master switch for this research preview feature is off or was never set. That switch is the managed setting `channelsEnabled`.